**Giving a saved MCP Inspector server a new name**

Turning the catalog entry `my-server` into `my-renamed-server` takes one MCP Inspector CLI command and no connection to the server. Renaming is one of the edits made by the `servers/edit` method, requested with the `--rename` flag:

```bash
mcp-inspector --cli --method servers/edit --server my-server --rename my-renamed-server
```

There is one exception tied to secret storage. If the Inspector keeps its secrets in an in-memory store, the rename is rejected, as those secrets would not outlast the run.